Priyanka, an indie game developer, has a page of goals, worries, and tasks about working with AI and no idea which to improve first.

An exercise in Claude Academy's AI Fluency for Builders course sorts such a list using the 4D Framework for AI Fluency. Learners take their builder brief, a document created in an earlier lesson, and mark each goal, concern, or task with the competency it most relates to. Delegation covers what AI should and shouldn't handle, Description covers communicating requirements and intent, Discernment covers evaluating or trusting output, and Diligence covers responsibility, testing, and accountability.

Priyanka then looks for the tag that appears most. If it is Discernment, her attention is already focused there, and that is usually where she will see the fastest gains.